`TextBlockParam.Type` already used a type from the `shared/constant` package before v2 of the Claude API Go SDK. In v2 (API version `2026-10-21`), required fields with a single possible value follow that pattern. Nearly all of them are the `Type` field of a struct under `client.Beta`: Agents, Deployments, Deployment Runs, Dreams, Environments, Memory Stores, Sessions, User Profiles, and Vaults. The change stops at required fields. An optional one such as `BetaManagedAgentsBashToolConfigParams.Type` still has its enum.